**What is the MLflow Skills plugin I saw in the Claude marketplace?**

MLflow Skills is a plugin in the Claude marketplace that gives Claude skills for tracing, evaluating and improving AI agents with MLflow, an open-source observability and evaluation platform. Its listing describes it as supporting the full agent improvement loop, written as instrument → trace → evaluate → iterate → validate. The work starts with adding tracing to an agent's code. It continues through analyzing traces and evaluating the agent systematically, and it reaches targeted fixes for specific issues, backed by regression tests. The plugin is used from Claude Code.